### What should my "Try again" button do?

**Asked by a newcomer:** After `access_denied` in the Claude linked billing flow, I show a retry button. At the moment it reopens the approval URL that I saved earlier. Is that the right approach?

**Answer:** Change it. With Claude Platform OAuth linked billing (beta), a retry starts with a new pushed authorization request, and you send the person to approve with that one. The saved URL is a poor bet because a `request_uri` works once and expires 10 minutes after you create it.

Before offering the retry, confirm that your own **Who can link** setting and **Test users** list aren't the cause, and ask the person to check their Claude account and role.